**Briefing: Asana's V1 and V2 MCP Servers for Claude Code Users**

**Subject.** The Asana plugin lives at `external_plugins/asana` in the GitHub repository `anthropics/claude-plugins-official`. It connects Claude Code to Asana, a platform for managing work as tasks, projects and goals, by way of Asana's V2 MCP server.

**The two servers.** The plugin's README gives the following picture.

| | V1 beta server | V2 server |
|---|---|---|
| URL | `https://mcp.asana.com/sse` | `https://mcp.asana.com/v2/mcp` |
| Status | Deprecated | Used by the plugin |
| Shutdown date | Wednesday 5 August 2026 | None stated |

**Handling the secret.** Connecting to V2 involves the Client Secret of an Asana OAuth app. When the `claude mcp add` command is given `--client-secret` with no value, Claude Code asks for the secret at a prompt. The README states that Claude Code then stores it securely in the OS keychain and never on disk.

**What the connection provides.** From the terminal, a user can create and manage tasks, search projects, update assignments and track progress. Requests are made to Claude Code in natural language. Among the README's examples, a user can ask for a list of their Asana workspaces or for the tasks assigned to them, and can have a task created in a named project with themselves as assignee. Other examples ask which tasks are due this week and search for projects on a topic such as onboarding.